To check whether an agent is a candidate for migration, look for a Messages API call repeated in a loop with tool execution between calls. In PHP it appears as `$client->messages->create()`, in Java or Rust as `client.messages().create()`, in C# as `client.Messages.Create()`, in Go as `client.Messages.New()`, and in Python as `client.messages.create()`. CLI users run `ant messages create`, and raw HTTP clients send `POST /v1/messages`. If your code also adds each tool result to the conversation history, most of that loop can be handed to managed infrastructure: the beta feature Claude Managed Agents.